**I assumed `claude self-hosted-agent-proxy download` always grabs the newest Agent Proxy build. Is that right? It also printed some legal text first, which surprised me.**

That assumption is mistaken. The command fetches a pinned version, and the pin comes from the Claude Code installation that runs it. On a proxy VM, that is the `claude` belonging to the proxy's account, so that copy of Claude Code decides which Agent Proxy version you receive.

The text you saw is expected. The self-hosted Agent Proxy is in public beta, and the command shows the license notice and the beta notice first. The download of the pinned version follows.